In January, the month to compare usage against is December of the year before, so a plain subtraction is not enough. Two conditional expressions cover that case:

```javascript
const prevMonth = month === 1 ? 12 : month - 1;
const prevYear = month === 1 ? year - 1 : year;
```

Here `month` counts from 1, because it is set by `now.getMonth() + 1`, and the month's length is read with `new Date(year, month, 0).getDate()`. This date handling belongs to `getUsageDashboard()`, a JavaScript sample for Zoom Video SDK usage in the Minutes Calculation for Billing guide of the Zoom plugin in the anthropics/knowledge-work-plugins repository.